Knitters describe a sweater, and a pattern-drafting agent responds with a stitch chart and a printable instruction sheet. In eval transcripts, the developer has been writing file paths into the reply text, which leaves reviewers unable to see which chart came from which step.

Claude Platform's hillclimb state schema (v2) gives every transcript step, a `Turn`, an optional `attachments: Attachment[]` field. It is meant for artifacts produced or consumed at that turn, such as files the model wrote or generated plots, and the report renders them below the turn's content:

```json
{
  "role": "assistant",
  "content": "Here is the yoke chart and the full pattern.",
  "attachments": [
    { "kind": "svg", "ref": "out/yoke.svg", "alt": "Yoke stitch chart" },
    { "kind": "pdf", "ref": "out/pattern.pdf" }
  ]
}
```

These `ref` paths are relative to the flow root. Files under 2 MB are inlined at build time, and larger ones become a download chip.